`api_key` is an optional argument of the `Anthropic` client in the Anthropic Python SDK. By default the client takes the key from the `ANTHROPIC_API_KEY` environment variable, so the two constructions below are equivalent. To avoid storing the key in source control, consider python-dotenv with a `.env` file that holds `ANTHROPIC_API_KEY="my-anthropic-api-key"`.

```python
import os
from anthropic import Anthropic

client = Anthropic(api_key=os.environ.get("ANTHROPIC_API_KEY"))

# Same default behavior
client = Anthropic()
```